**`$.tool.check` and `$.state.get` in the Claude Code `diff` mod**

`$.tool.check` and `$.state.get` are two of the calls that the Claude Code `diff` mod makes on `$`, the first argument of its hook functions `($, e, next)`. The mod calls `tool.check` for three tools: `Read`, `Grep` and `Glob`. It calls `state.get` for the added folders, which are in the engine's `rules`. The `diff` mod is the built-in plugin that shows a session's uncommitted changes in the `/diff` pane.